Setting up OAuth against the Zoom REST API is demonstrated in official Zoom repositories catalogued by the Zoom plugin in Anthropic's knowledge-work-plugins repository. A starter for user-level OAuth is published as `user-level-oauth-starter`, and a Node.js OAuth sample is published as `oauth-sample-app`. Anyone who needs Zoom's API v2 documentation on GitHub will find it in the repository zoom/api.